Because operators choose how software is configured, and real deployments between them run every configuration, a code path behind a configuration option still counts as one an attacker may reach. The needed options get recorded as metadata, but they never serve as grounds for dropping the path, and each configuration-gated branch is assumed takeable. This configuration-independent rule for computing reachability comes from the Early Reachability Audit, the second stage of the attack-surface-analysis skill in the Claude Security plugin.